Scrolling through a wide financial sheet, a managing director loses sight of the year labels and line names, and the ragged columns make figures hard to compare. The presentation step of the datapack-builder skill, which belongs to the investment-banking plugin in Anthropic's financial-services repository, covers these points when Claude builds a data pack, an Excel workbook prepared for investment committee review. Claude freezes the top row and the first column on each data tab, which keeps those labels in view during scrolling. It sets appropriate column widths, typically 12-15 characters. All numeric data is right-aligned, and all text and headers are left-aligned. Single and double underlines are added per accounting standards, and the overall appearance is kept clean and minimal.